When validation of a Claude plugin directory submission ends without a report and without naming a cause, three things need inspecting. One is whether file and folder names are valid on both Windows and macOS. Another is whether the plugin path uses only allowed characters and matches the repository's capitalization. The last is whether a `.gitattributes` file holds a disallowed attribute such as `export-ignore`. A failure in any of them gives the identical developer portal error, **Couldn’t validate that repository**.